# How to Start Translated Live Transcription with the Zoom Meeting SDK for Windows

Live transcription is the Zoom Meeting SDK's automatic speech-to-text feature, with optional translation. This procedure follows the Windows captions example in the Zoom plugin from anthropics/knowledge-work-plugins. It assumes that `g_captionController` already points to an `IClosedCaptionController`, the SDK interface that controls captions.

Four methods are called in the order below. Each returns an `SDKError`, which the example checks against `SDKERR_SUCCESS`.

1. **Start the service.** Call `StartLiveTranscription()`. If it fails, the example notes that host permission may be needed.
2. **Declare the spoken language.** Call `SetMeetingSpokenLanguage(0)`, where 0 is English. For all of the options, the example points to `GetAvailableSpokenLanguageList()`.
3. **Pick the translation target.** Call `SetTranslationLanguage(1)` to translate into Chinese. Passing -1 disables translation.
4. **Receive the original speech.** Call `EnableReceiveSpokenLanguageContent(true)` so that the app receives the content in the original spoken language.

```cpp
SDKError err;

err = g_captionController->StartLiveTranscription();
if (err != SDKERR_SUCCESS) {
    std::cerr << "Failed to start transcription: " << err << std::endl;
    // May need host permission
}

err = g_captionController->SetMeetingSpokenLanguage(0);
if (err != SDKERR_SUCCESS) {
    std::cerr << "Failed to set spoken language: " << err << std::endl;
}

err = g_captionController->SetTranslationLanguage(1);
if (err != SDKERR_SUCCESS) {
    std::cerr << "Failed to set translation language: " << err << std::endl;
}

err = g_captionController->EnableReceiveSpokenLanguageContent(true);
if (err != SDKERR_SUCCESS) {
    std::cerr << "Failed to enable spoken language content: " << err << std::endl;
}
```

In this code a failed call only logs its error. Execution then continues to the next call.